**Q: How long is the introduction of a protocol supposed to be when Anthropic's clinical trial skill writes it, and how is it divided up?**

The clinical-trial-protocol skill, part of the healthcare plugin in Anthropic's GitHub repository anthropics/healthcare, sets a target of about 400 lines. The instruction belongs to Step 2, Clinical Protocol Foundation, which produces the title page and Sections 1-6. Section 2 is the Introduction, and the skill tells Claude to write it as three subsections:

- 2.1 Study Rationale: 50 lines
- 2.2 Background: 250 lines
- 2.3 Risk/Benefit Assessment: 100 lines

Background is the longest of the three. The skill's README warns that the output is a preliminary protocol only and does not constitute official FDA or IRB determination or approval.